`onUserVideoStatusChanged`, `onUserAudioStatusChanged` and `onUserShareStatusChanged` are the `IZoomVideoSDKDelegate` callbacks through which the Zoom Video SDK reports media status changes. In the Zoom plugin's Video SDK Linux guide, the video and audio callbacks each take the relevant helper and a vector of users. The share callback differs, taking the share helper, a single user and an `IZoomVideoSDKShareAction*`.

```cpp
virtual void onUserVideoStatusChanged(IZoomVideoSDKVideoHelper*, IVideoSDKVector<IZoomVideoSDKUser*>*) override { /* Video status changed */ }
virtual void onUserAudioStatusChanged(IZoomVideoSDKAudioHelper*, IVideoSDKVector<IZoomVideoSDKUser*>*) override { /* Audio status changed */ }
virtual void onUserShareStatusChanged(IZoomVideoSDKShareHelper*, IZoomVideoSDKUser*, IZoomVideoSDKShareAction*) override { /* Share status changed */ }
```